"A moment to reflect" and "Goals" are two parts of Claude's monthly recap, and each has its own condition. "A moment to reflect" offers three questions on iOS and Android, and selecting one opens a new chat with that question. "Goals" is for Pro, Max, and Ultra plans: the user types a goal, and Claude sets up a scheduled check-in on it with them. The recap as a whole also covers the Free plan, excludes Team and Enterprise, and appears only when memory is on.